UpdateMemory modifies an existing memory, a text document in a Claude Managed Agents (beta) memory store:

```
POST /v1/memory_stores/{memory_store_id}/memories/{memory_id}
```

The request can change `content`, change `path` (which renames the memory), or change both. The target is selected by its `mem_...` ID in the URL. CreateMemory differs here, because it addresses a `path` and not an ID.